**I copied my Claude API skill upload command over to Microsoft Foundry and kept the `Authorization: Bearer` line. That carries over as is, doesn't it?**

The Microsoft Foundry example for Create Skill Version authenticates differently: it sends the key in an `api-key` header instead of `Authorization: Bearer`. The URL changes too, using your Foundry resource name as part of the host and an `/anthropic` prefix before the path:

```bash
curl https://$ANTHROPIC_FOUNDRY_RESOURCE.services.ai.azure.com/anthropic/v1/skills/$SKILL_ID/versions \
    -H 'Content-Type: multipart/form-data' \
    -H 'anthropic-version: 2026-10-21' \
    -H "api-key: $ANTHROPIC_FOUNDRY_API_KEY" \
    -F 'files[]=@/path/to/file'
```

The content type, the version header and the `files[]` form data match the Claude API command. Keep all files in one top-level directory with SKILL.md at its root.